**Q: From an ops angle, what changes when Claude Opus 5 replaces Claude Opus 4.8 in production?**

Two operational details shift on the Claude API. The prompt-cache minimum drops from 1024 tokens on Opus 4.8 to 512 on Opus 5, so shorter prompts qualify for caching. And Opus 5 has its own rate-limit bucket, separate from the combined Opus 4.x pool.

Otherwise Claude Opus 5 is a drop-in upgrade with the same feature set as Opus 4.8. It's meant for complex agentic coding and enterprise work, and it's strongest on deep reasoning, agentic and long-horizon work, and test-time compute scaling. It isn't the ceiling, though: the Fable models remain the highest-capability tier.